**Q: Admin here. Which managed configuration changes can interrupt people's running SSH remote sessions in Claude Desktop?**

When Claude Desktop launches and reaches the SSH host, it can end a Claude Code engine that started before you made any of these changes:

- Turning off telemetry, traces, or a category of content capture
- Changing the inference provider, the provider's address, or `otlpEndpoint`
- Removing a host from `allowedEgressHosts`
- Blocking more in `disabledBuiltinTools`

Ending the engine cuts short a running turn, along with its commands. The app acts when it launches and reaches the host, not at the moment you make the change. It also "can" end the engine, so end it yourself if you need to be sure that it has stopped.